**Which Claude API credential fits where your code runs**

Start by asking where the code that calls the Claude API will run. If the answer is a CI pipeline, or a server with an identity provider, use Workload Identity Federation. If it is the developer's own machine, sign in with the `ant` CLI. When both options are ruled out, for instance because a tool requires a key, the fallback is a Developer API key.